**The pushed authorization request in a retry**

A pushed authorization request is what an app creates in order to send a person to approve linked billing in Claude Platform OAuth (beta). After an attempt ends in `access_denied`, a retry begins with a new one. The app creates the fresh request and sends the person to approve with it. The `request_uri` from an earlier attempt can't be reused, since each works once.